"No call is placed without you confirming that specific number and brief." The sentence is addressed to the user, and it means that both the phone number and the brief for the call must be confirmed before an AI caller phones a business. This statement comes from the Claude marketplace listing for PlaceCall, a plugin that places real outbound calls to US businesses.